A contractor has inherited a Zoom integration from a nonprofit's former volunteer. Getting a token appears to work, yet the Zoom API call that follows fails. He does not know how the app was originally set up.

The OAuth 5-Minute Preflight Runbook in the partner-built Zoom plugin for Claude ends with a guardrail that ties each flow to the app behind it. If the code uses `account_credentials`, the app must support the S2S (server-to-server) flow. If it uses `authorization_code`, the app and its redirect configuration must support user consent.

For his exact symptom, where auth appears valid but the API fails, the runbook says to verify three things: app type, scope level and account ownership assumptions. He finds the `grant_type` in the inherited code, confirms that the app supports that flow, and then checks the scope level and which account owns what.